Customer names and customer-notification deadlines appear on one Claude for Manufacturing dashboard, and that content is why the plugin treats it as internal. What the page shows of a nonconformance report (NCR) or an 8D is limited to an identifier plus a single line of summary. Full documents are kept off it, as is anything taken from a redacted customer pack. The dashboard governed by this by-reference rule is the Quality Register.